**Q: We're designing an MCP server and assumed one conversation per connection, with follow-up calls always hitting the same process. Any problem with that?**

Both assumptions go against the Model Context Protocol (MCP) specification 2026-07-28. Servers SHOULD be prepared to handle requests associated with multiple tasks, threads or conversations, so one connection may carry work from several of them. Servers also SHOULD NOT require a client to reuse the same connection or process to perform related operations, so a follow-up call may reach you over a different connection.

MCP is stateless, meaning each request contains what is needed to process it. To tie related operations together, use an explicit identifier that the client passes on each request; that is a MUST for any state spanning multiple requests.